The LLM integration pattern in the Zoom plugin's Team Chat skill connects a Zoom chatbot to a large language model. Inside the `bot_notification` case of the webhook handler, it extracts `toJid`, `cmd` and `accountId` from the payload, passes the user's input to `callClaude(cmd)`, and returns the answer as a plain-text `message` component through `sendChatbotMessage`.

```javascript
case 'bot_notification': {
  const { toJid, cmd, accountId } = payload;

  // 1. Call your LLM
  const llmResponse = await callClaude(cmd);

  // 2. Send response back
  await sendChatbotMessage(toJid, accountId, {
    body: [{ type: 'message', text: llmResponse }]
  });
}
```